# Field notes: opt status scopes for Zoom Phone SMS

Four Zoom Phone endpoints deal with the opt statuses of phone numbers, according to the granular scopes reference that ships with the Zoom plugin for Claude in anthropics/knowledge-work-plugins. The reference lists each endpoint with its OAuth scopes, where a trailing `:admin` or `:master` marks the variant. Three of the endpoints belong to the SMS Campaign group and one belongs to SMS Consent.

Within SMS Campaign, "List opt statuses of phone numbers assigned to SMS campaign" is paired with `phone:read:sms_campaign_number_opt_status:admin` or `:master`. Its counterpart for changes, "Update opt statuses of phone numbers assigned to SMS campaign", is paired with `phone:update:sms_campaign_number_opt_status:admin` or `:master`.

The third campaign endpoint, "List user's opt statuses of phone numbers", reuses the read scope but is listed in three forms:

```
phone:read:sms_campaign_number_opt_status
phone:read:sms_campaign_number_opt_status:admin
phone:read:sms_campaign_number_opt_status:master
```

The first line has no suffix. Among SMS Campaign endpoints, this is the only one with such a form; the rest have `:admin` and `:master` variants alone. The campaign-level list endpoint is one of those, even though it shares the resource name.

SMS Consent uses a different resource. "List opt statuses of phone numbers assigned to SMS consent" takes `phone:read:sms_consent_number_opt_status:admin` or `phone:read:sms_consent_number_opt_status:master`. The consent and campaign read scopes differ by a single word, `consent` in place of `campaign`, and the SMS Consent group shows only this read endpoint.